**Giving only some places access to an unlisted service in Claude Tag**

When an HTTP API should be reachable from fewer places than every workspace and channel, a Claude Tag admin picks where to set it up. For a single workspace or channel, start on that place's page: **Claude's access** > **Add** > **Connector** > **Connectors** tab > **Connect new** > **Custom connector** > **Continue**. To follow the places where a bundle applies, start on the bundle's page: **What's in it** > **Add** > **Connector** > **Custom connector**. To limit it to some channels, set the restriction on the page of the custom connector itself.